Interns at a museum's digital lab may look at the environments behind an exhibit-guide agent but must not alter them. Their supervisor drafted an AWS IAM policy for Claude Platform on AWS denying `aws-external-anthropic:Create*`, `Update*` and `Delete*`, and assumed nothing writable remained.

Two actions slip through. Archiving is authorized by `ArchiveEnvironment`, which a `Delete*` deny does not block. The action that self-hosted sandbox workers use to poll, acknowledge, heartbeat, stop and post results on work items, `ProcessEnvironmentWork`, matches none of `Create*`, `Update*`, `Delete*` or `Archive*`, so adding a fourth wildcard would still miss it.

Closing every write route under `/v1/environments` takes a deny on five actions:

```text
aws-external-anthropic:CreateEnvironment
aws-external-anthropic:UpdateEnvironment
aws-external-anthropic:ArchiveEnvironment
aws-external-anthropic:DeleteEnvironment
aws-external-anthropic:ProcessEnvironmentWork
```